An internal tools developer at a logistics firm is building a dashboard of messages that Anthropic has flagged for review. Each row needs a column that shows who the message is attributed to, and he wants to know how many cases his code must handle.

The review part of Anthropic's beta Compliance API describes this with `BetaComplianceReviewActor`, defined as who a message is attributed to. It takes one of four types:

- `BetaComplianceReviewUserActor`
- `BetaComplianceReviewAPIActor`
- `BetaComplianceReviewServiceAccountActor`
- `BetaComplianceReviewFederatedActor`

Because the actor is always one of these alternatives, his column needs four branches: user, API, service account and federated actor. Code that assumed every flagged message came from a user actor would miss the other three.